**`rate_limits.spend_limit` and gateway spend in dollars**

`rate_limits.spend_limit`, part of the Claude Code status line's data, gained three fields in version 2.1.284 (September 28, 2026): `used_usd`, `limit_usd` and `period`. The same release added dollar amounts to the Claude apps gateway spend limit shown in `/usage` and in the status line, for example "$271.40 / $500.00 spent this month". The amounts appeared only when the gateway itself ran version 2.1.284 or later.